A week after generating a batch of pub quiz questions with a team of agents, a trivia app developer wants to see how one odd answer came about. She assumes the conversation vanished when the job ended.

It is still there unless she deleted it. In Claude Managed Agents (beta, header `managed-agents-2026-04-01`), sessions are stateful resources, and transcripts persist until you delete them. Managed Agents, including session threads (each agent's own workspace in a multiagent session), is not eligible for zero data retention (ZDR). The one exception is self-hosted Managed Agents under Legacy ZDR. The applicable endpoints are `/v1/agents`, `/v1/sessions` and `/v1/environments`.

To read the quiz agent's history, she lists its thread's events with the Python SDK:

```python
for event in client.beta.sessions.threads.events.list(
    thread.id,
    session_id=session.id,
):
    print(f"[{event.type}] {event.processed_at}")
```